Tool choice on Claude Fable 5.2 and Claude Mythos 5.2 has two supported values and two that fail, unchanged from Claude Fable 5.1:

```text
{type: "auto"}               supported, the default
{type: "none"}               supported
{type: "any"}                400 error
{type: "tool", name: "..."}  400 error
```

The two failing values are the ones that force a tool call. A Messages API request to either model that makes no tool choice uses `{type: "auto"}`.